**Q: Does every API call my Claude Code mod makes need a stub in tests? Mine pass, so I figured I had them all covered.**

A: Not every call does, but a pass doesn't prove full coverage. Under `claude plugin test`, calls to `$.ui.invalidate`, `$.state`, and `$.session.append` need no stub, the term for a hook that answers in Claude Code's place. Calls to `$.clock` need the test kit's ready-made mock, `mock.clock(on)`. Without it, your mod's `$.clock.now()` fails with `no implementation for clock.now`.

A passing test can hide a `no implementation for` error, which means your mod made the named call and no stub answered it. Each call that fails with that error needs a stub.